`https://api.zoom.us/v2/users/HOST_USER_ID/meetings` is the Zoom REST API endpoint that creates a meeting when it receives a POST. The request needs the headers `Authorization: Bearer ACCESS_TOKEN` and `Content-Type: application/json`, as in this example from the Zoom plugin's `build-zoom-rest-api-app` skill:

```bash
curl -X POST "https://api.zoom.us/v2/users/HOST_USER_ID/meetings" \
  -H "Authorization: Bearer ACCESS_TOKEN" \
  -H "Content-Type: application/json" \
  -d '{
    "topic": "Team Standup",
    "type": 2,
    "start_time": "2025-03-15T10:00:00Z",
    "duration": 30,
    "settings": {
      "join_before_host": false,
      "waiting_room": true
    }
  }'
```

With Server-to-Server (S2S) OAuth, the path takes an explicit host user ID or email. The skill warns: "Do not use `me`."